**The review stage of a Linked billing app**

A Linked billing app, built on the Claude Platform OAuth beta, lets customers link their organizations so that Anthropic charges them for requests the app bills to them. Before it is live, only test users can link: these are the people named on the app's **Test users** list in the Claude Console. Submitting the app moves its status to **In review**.

Testing continues while Anthropic reviews. Test users keep their connections, and the list stays editable, so people can be added or removed. Both remain true after a **Not approved** result.

The app itself can also be edited. In the **Testing**, **In review** and **Not approved** statuses, an edit on the **Appearance** or **Settings** tab is stored with **Save changes**, and a logo change saves at the moment of upload or removal. No dialog box asks for confirmation, and the status stays the same. An edit made during a review replaces what Anthropic reviews with the edited app. This behavior also covers a live app whose change is in review.

When the review ends, the result appears on the app's page, and Anthropic usually emails it to the person who published the app. There are two outcomes:

- **Approved.** The app is live and reads **Active** on the OAuth apps page. **Who can link** shows **Any Claude user**, the **Test users** list is hidden, and the test users' connections stay.
- **Not approved.** The developer can't publish the app again on their own.

Organizations that Anthropic invoices for API usage skip this stage. With invoiced billing, Anthropic doesn't review the app at publishing, and later changes to the live app never start a review.